Micro-sprints are the working format that replaced two-week sprints at League, a healthcare company that uses Claude Enterprise. In a micro-sprint, a pod of three or four people scopes, builds and lands production-ready code behind a feature flag in a single sitting. Anthropic's case study on League quotes CTO Dan Galperin on the change: "What we would have called two weeks of scope, we now practice doing in three hours."